Gareth, who looks after infrastructure for a travel agency, is ending Claude's access to an IAM role in a hurry. He has stopped new sign-ins, revoked the role's sessions and checked CloudTrail. Then he remembers that this role can assume a second role used for reporting.

Cutting off a Claude Tag AWS role has a final step for this case. It applies when two conditions hold: the role can assume other roles, and the connection allowed a host for STS, the AWS Security Token Service. A wildcard counts, so an allowed host of `*.amazonaws.com` meets the second condition just as `sts.amazonaws.com` does.

Gareth's connection listed `*.amazonaws.com`, so he revokes the reporting role's sessions too. He warns the analysts first, because revoking a role's sessions affects everyone who uses that role, not only Claude.